# Code review: a profile export job upgraded to Anthropic Go SDK 2.19.0

The pull request raises the Anthropic Go SDK to 2.19.0 (2026-12-07). The job exports data from the beta user profiles resource, and these two declarations of its own were left untouched:

```go
const profilesBeta = "user-profiles-2026-09-04"

var exportFields = []string{
	"trust_grants",
	"external_id",
	"external_user_onboarded_at",
}
```

**Comment 1, on `profilesBeta`.** Please delete this constant and stop passing it. As of 2.19.0, sending `user-profiles-2026-09-04` made the user profiles resource answer in that older format, which the SDK's types did not describe. Switching to `user-profiles-2026-08-18` does not help, because it had the same effect.

**Comment 2, on `exportFields`.** All three names were removed from beta user profiles in 2.19.0, and the type of `trust_grants` went with it. `programs` took over from `trust_grants`, while the external ID and the onboarding time moved under `external_user_details`:

```go
var exportFields = []string{
	"programs",
	"external_user_details.reference_id",
	"external_user_details.onboarded_at",
}
```

**Comment 3, optional follow-ups.** The same release offered four smaller additions that this job could use:

- Listing workspaces accepted a `user_profile_ids` filter.
- Workspaces gained the `storage_capacity_reached` error code, which deserves a case in the error handler.
- The eligibility list methods of beta user profiles got typed errors.
- Organization skills analytics included `plugin_id`.

**Verdict.** Changes requested on comments 1 and 2. Comment 3 can wait for a later pull request.